**My Claude Fable 5 agent runs asynchronously for hours. How can it hand the user an exact draft midway without stopping?**

Give it a client-side send-to-user tool, which delivers messages verbatim without ending the turn:

```json
{
  "name": "send_to_user",
  "description": "Display a message directly to the user. Use this for progress updates, partial results, or content the user must see exactly as written before the task finishes.",
  "input_schema": {
    "type": "object",
    "properties": {
      "message": {
        "type": "string",
        "description": "The content to display to the user."
      }
    },
    "required": ["message"]
  }
}
```

When Claude calls `send_to_user`, render the input in your UI and return a simple acknowledgement as the tool result. Tool inputs are never summarized, so the draft arrives intact. Also add a system prompt instruction to use it, because Claude Fable 5 rarely calls the tool without one.